**Q: What is Katana Cloud Inventory, and why does it show up in the Claude marketplace?**

Katana Cloud Inventory is inventory management software for product businesses. It has a listing in the plugins section of the Claude marketplace, under the tagline "Run inventory, orders and production in Katana from Claude." The listing says that bringing Katana into Claude lets a business run stock, orders and production on live data, without switching apps. In practice, that means the work on Katana records happens from inside Claude, against the current data in Katana, and the user doesn't move back and forth between the two applications. The listing page has an "Add to Claude" button for adding it.